Platform support for multiagent orchestration in Claude Managed Agents, where one agent hands work to others, comes in two tiers. The Claude API, Claude Platform on AWS and Claude Models on Google Cloud (Anthropic managed) offer it in beta for all models. Amazon Bedrock offers the beta too, with a narrower `multiagent` block: `coordinator` is the only type it takes. The `multiagent_20261001` type is unavailable on Bedrock, and so are advisor models, which an agent consults for guidance.